Moving a workload from the Claude API to Claude Models on Google Cloud, whether Anthropic managed or Google managed, or to Microsoft Foundry (hosted on Anthropic) leaves one support list unchanged. All four cover Claude Mythos 5.2 and 5.1, Claude Fable 5.2, 5.1 and 5, Claude Sonnet 5.6 and 5.5, and Claude Opus 5.6, 5.5 and 5. The list is for fallback credit, the beta on the Messages API in which a refusal's token makes a retry on another model cheaper.